# Worked example: a member leaves a Claude Team organization and returns

Maya belongs to an organization on the Claude Team plan; the rules below also hold for the Enterprise plan. She has created three projects: "Style guide", shared with the entire organization; "Budget", shared only with Omar; and "Drafts", which is private. She has also shared the URL of one chat with her colleagues.

**After Maya is removed**

"Style guide" shows up under the "Team" tab, and the remaining members can view or edit it according to their permissions. Omar finds "Budget" under his "Shared with me" tab, because Maya shared it with him specifically. When Omar clicks the chat link, he reads: "Conversation not found. The requested conversation either doesn't exist or you don't have permission to access it."

**After Maya is added back**

Later the organization adds Maya again with the same email address. Her previous chats are restored. Her previous projects are not, and neither are the chats associated with them. That includes "Drafts", even though she created it as a private project.

Maya asks the Primary Owner to move "Drafts" back into her account. This cannot be done: no method exists to restore or transfer previous projects or their associated chats to a user who rejoins with the same email. What the Primary Owner can do is export Maya's project data and chats, with the caveat that custom data retention settings may affect the export.